Backed mode, opened with `backed='r'` in `sc.read_h5ad`, is one of three remedies that the scvi-tools troubleshooting guide in Anthropic's bio-research plugin lists for memory errors when a dataset is too large for system RAM. The other two are subsampling for initial exploration, here 50,000 random cells without replacement, and cutting the gene count to highly variable genes.

```python
adata_sample = adata[np.random.choice(adata.n_obs, 50000, replace=False)].copy()

adata = sc.read_h5ad("large_data.h5ad", backed='r')

adata = adata[:, adata.var['highly_variable']].copy()
```